Priya administers laptops for a logistics firm. Its shipment-tracking MCP server runs as a local command and needs a token that changes often, and she has been editing the token into the configuration by hand.

In Claude Desktop on 3P, a `stdio` (local command) entry in the `managedMcpServers` key accepts `envHelper`, a script that prints environment variables as a JSON object to stdout. It runs when the local server starts, its result is cached for `envHelperTtlSec`, and its values take priority over `env`.

```json
{
  "name": "shipments",
  "transport": "stdio",
  "command": "/opt/tools/shipments-mcp",
  "envHelper": "/opt/tools/shipments-env.sh"
}
```

If a bootstrap server delivers `envHelper`, it applies only after the user approves it, unless machine-scoped device management set that server's address. The `trustBootstrapDelivery` key overrides that default. A value set in an MDM profile, the local configuration file or the Enterprise Admin Console needs no approval.